**Which stops still get the closing stages**

Hitting the latency target, finishing every planned measurement, or spending the budget or time down to the held-back reserve all stop the exploration of Claude API latency changes, yet none of them skips the wrap-up. The two results are still chosen, kept changes are still removed once each, and the final re-run on the eval still happens. An instruction to stop is different: billing ceases and the report covers what stands. Those are the ending conditions of a measured latency-optimization search.